**The `between_tools` key in `ThinkingTypes`**

`between_tools` is a key of `ThinkingTypes`, the Claude Models API object that says which `thinking.type` values a model accepts. It is false exactly when a request that sends thinking type 'between_tools' gets a 400 from that model. Type 'between_tools' turns thinking off, and a request that sends it can still be rejected for another reason, such as an effort level the model does not allow with thinking off.

```
between_tools: CapabilitySupport
```